**Say I've got a vague ticket like "checkout page is broken." Can Pendo's Novus help me dig into it from Claude Code?**

Yes. Zain Lakhani, Pendo's Chief AI Officer, said Pendo exposes everything in Novus as an audit trail, so a developer holding a ticket like that can talk to Novus to get the exact details. Questions he listed include where the rage clicks were, where the session replay went blank, and what is happening in the funnel. When you call Pendo's MCP from Claude Code, Pendo spins up a managed agent session behind the scenes, which does the research and returns the results. Novus is Pendo's product for detecting and fixing usability issues, and it runs on Claude Managed Agents.